`/math-proof:siege`, in the math-proof plugin, limits how its judge may react when a worker's result file REFUTED the missing statement (the one unproved step in the chain to the goal) exactly as stated. Merely excluding the counterexample's class does not rescue the statement, unless a PROVED ledger entry already settles that class and the chain says so. Two options remain: state a corrected missing statement and re-derive the chain for it in full, or record the line as dead and build the chain of the next most promising line.